A screenplay-formatting startup sketches its architecture on a whiteboard. Each production company gets an agent in a sandbox and pays for its own Claude usage. The open question is which box renews the hourly credential.

Linked billing, offered under Claude Platform OAuth as a Beta Service, puts that job on the back end. A customer has two OAuth tokens: an access token that bills them and lasts at most 1 hour, and a refresh token that obtains a new pair. The sandbox receives the access token alone. The refresh token never goes in. The back end performs every refresh and sends each new access token to the sandbox.

One step comes before the build: read section 4.1(b) of the Linked Billing Beta Terms at https://www.anthropic.com/legal/linked-billing-terms. If anything in it raises a question, the Anthropic account team is the place to ask.